"How AI works" is a part of the Claude Academy course "AI Fluency for pK–12 Educators", and it contains a single lesson, "AI capabilities and limitations". In the course outline, this part sits between "Introduction and AI Fluency framework" and "Using AI responsibly". A learner who finishes "Explore!", Lesson 4 of 10, is pointed to "AI capabilities and limitations" as the next lesson.